**Q: I've avoided having Claude Code write tests because I figured it would ignore our framework and produce something in a totally different style. Is that what happens?**

That isn't how it works. Claude Code can generate tests that follow your project's existing patterns and conventions. When generating tests, Claude examines the test files already in the project and matches the style, the frameworks and the assertion patterns that they use.

Your part is to say what the tests should check. Be specific about the behavior you want to verify. A prompt like "add tests for the notification service" produces test scaffolding, and a follow-up like "add test cases for edge conditions in the notification service" points Claude at particular behavior.